"What exactly am I agreeing to?" asks a tooling designer who wants several versions of a molded enclosure and dislikes approving anything vague.

The design-space-explore skill in Anthropic's Claude for Manufacturing plugin has Claude show three things before running anything. The first is each parameter and its range. The second is the step or sampling strategy, which can be a fixed step, a set of named values or a sampling method, along with the reason for choosing it. The third is the resulting variant count, stated as a number instead of being implied by the ranges. The skill's own example reads:

> *"wall_thickness 3.0 to 5.0mm in 0.5mm steps (5 values) × rib_count 2 to 4 (3 values) = 15 variants. Confirm before I generate?"*

With all three in view, the designer can judge the plan before any CAD variant exists.